**`fast speed not supported for model`: when it appears and when it doesn't**

`fast speed not supported for model` is a save-time error in self-hosted Claude Managed Agents. It is returned when you save an agent with `speed` (`Speed` in C# and Go) set to `"fast"` and the server doesn't accept fast mode for the agent's model. Agents saved earlier are treated differently. Should the server later stop accepting fast mode, for example after a change of inference provider, they show no error and run at standard speed.